**Tools in the GoCardless plugin**

The GoCardless plugin, a listing in the Claude marketplace for building GoCardless payment API integrations, provides two tools. Their names appear in the listing as follows:

```
integrate_with_gocardless
read_gocardless_resource
```

The first tool listed is `integrate_with_gocardless`, and the second is `read_gocardless_resource`. No other tools appear in the listing on claude.com.